**The three inbound ranges for Claude services**

Anthropic's inbound addresses consist of two IPv4 ranges and one IPv6 range:

```text
160.79.104.0/23
153.61.224.0/22
2607:6bc0::/48
```

Your network connects to them to use the Claude API, Claude Console and claude.ai, Team and Enterprise plans included. Where outgoing traffic is restricted, allow connections to these ranges. API requests on Claude Platform on AWS or Claude Models on Google Cloud (Anthropic managed) go to the cloud provider's endpoint, so the ranges don't apply to them.